**Q: I already cast numeric tool arguments to integers in my handler. What would strict mode catch that my casting doesn't?**

Casting handles only part of what can go wrong. On the Claude API, a tool defined without `strict: true` can receive inputs with incompatible types or with required fields missing, and either one breaks functions and causes runtime errors. Take an integer `passengers` parameter. Non-strict output might be `"2"`, which a cast fixes, or `"two"`, which a plain cast can't parse. A required field that never arrives leaves nothing to cast. With strict tool use on a supported model such as `claude-opus-5-6`, the response contains `passengers: 2`, and the input follows your `input_schema`, including its `required` list. That guarantee applies when the stop reason is `tool_use`.